Suppose an eval case requires its result under a particular filename or in a particular format, and the prompt never says so. That case is under-specified, as is any case that omits a required output. Now suppose a different prompt lists every step for the model to follow and leaves no decision open. This second case is over-specified. An audit of an eval's success criteria should note failures in either direction.